A payroll specialist knows her month-end close thoroughly and has written it up for Claude, but she has never programmed and cannot tell whether last week's edit made things better. Anthropic described authors like her in March 2026. It said that since launching Agent Skills the previous October, it had noticed that most skill authors are subject matter experts, not engineers. They know their workflows but lack tools to tell whether a skill still works with a new model, triggers when it should, or improved after an edit. The skill-creator enhancements announced on March 3, 2026 were meant to close that gap by bringing some of the rigor of software development, namely testing, benchmarking and iterative improvement, to skill authoring without requiring anyone to write code.